**I assumed Claude can only use one skill per conversation, so I'm cramming our report format, review checklist and issue-tracker rules into one giant SKILL.md. Good plan?**

The assumption is wrong: Claude can use more than one skill in a conversation. That removes the reason to merge everything, and merging works against you, because several focused skills combine better than a single large one.

Give each workflow its own custom skill. In your case that means three folders, each with its own `SKILL.md` instructions: one for the report format, one for the review checklist, and one for the issue-tracker rules. Every skill then carries its own description, which Claude reads to decide whether that skill applies to the task at hand.